Shown once, named by an Owner, and limited to the lifetime picked under **Expires in**, this credential is what a tunnel client connects with in a Claude Enterprise MCP tunnel. Its reach is broad, because whichever client uses it can receive any of the tunnel's requests. Note its expiry date when it's issued. It is the connect token, made on the tunnel's claude.ai page through **Connect tokens** > **Create connect token**.